A tutoring app uses direct chat calls for quick answers and a longer-running agent for building lesson plans. Its developer wants to choose the processing location for both and worries that each half will need a different model.

On the Claude API, data residency (the `inference_geo` control over where inference runs) covers the Messages API and Claude Managed Agents with one identical model list:

- Claude Fable 5.2, 5.1 and 5
- Claude Mythos 5.2, 5.1 and 5, plus Claude Mythos Preview
- Claude Opus 5.6, 5.5, 5, 4.8, 4.7 and 4.6
- Claude Sonnet 5.6, 5.5, 5 and 4.6
- Claude Haiku 5.5

She can pick Claude Sonnet 5.6, for example, for both halves. The chat calls set `inference_geo` per request or use the workspace default, and the lesson-plan agent pins `inference_geo` in its model configuration. The accepted values are `"us"` and `"global"`.